Diego has four customer calls most mornings and gets up early to write himself notes for each. On Fridays he also types out the same request for a rundown of his open deals. He would prefer to find both waiting when he sits down.

Claude can have routine sales prep ready before the day starts. A brief for each call or a weekly pipeline summary can be saved as a skill, which is a saved set of instructions for one task, or it can be run on a schedule. Diego connects his calendar, email, and CRM, tries the work once on a real task, and then schedules it. Scheduled tasks have their own approval mode, and a new one may be set to act without asking, so he opens each task after creating it and checks its mode.